Tomasz is writing a small internal tool that turns on workload identity federation rules for workspaces, and he is unsure which ID belongs in the URL and which belongs in the payload.

In the Claude API's Add Federation Rule Workspace endpoint, the rule goes in the path and the workspace goes in the body. The path is `POST /v1/organizations/federation_rules/{federation_rule_id}/workspaces`, where `federation_rule_id` is a string holding the ID of the federation rule. The body has one parameter, `workspace_id`, a string with the tagged ID of the workspace to enable the rule for:

```json
{
  "workspace_id": "wrkspc_01AbCdEfGhJkLmNpQrStUvWx"
}
```

The `anthropic-version` header is optional. Authentication is not: his tool must send an OAuth access token with the `org:admin` scope, since Admin API keys are not accepted here.